**I figured I'd just paste an Anthropic API key into curl to list Managed Agents sessions on Bedrock. Is that how auth works there?**

The reference curl example for List Sessions (Amazon Bedrock), a beta Managed Agents endpoint, doesn't use an Anthropic API key. It signs the request with AWS Signature Version 4 (SigV4) using AWS credentials. Two curl options do the signing:

```bash
--aws-sigv4 "aws:amz:$AWS_REGION:bedrock" \
--user "$AWS_ACCESS_KEY_ID:$AWS_SECRET_ACCESS_KEY"
```

The `--aws-sigv4` value ends with your region and the signing service name, which is `bedrock`. The `--user` value joins your AWS access key ID and secret access key with a colon. The same `$AWS_REGION` appears in the URL, `https://bedrock.$AWS_REGION.amazonaws.com/anthropic/v1/sessions`. The example also sends the AWS session token in an `x-amz-security-token` header.